Daniel, a startup founder who still does his own selling, has dozens of names at a target company. He cannot tell who would back his product internally and who controls the budget.

The stakeholder mapping step of the `generate-account-plan` command addresses this. The command is part of the partner-built Common Room plugin in Anthropic's `anthropics/knowledge-work-plugins` repository. It tells Claude to fetch the top 5 contacts at the company, sorted by member score descending, so the contact with the highest member score comes first. Claude is then to classify each of the five into one of these roles:

- Champion
- Economic Buyer
- Influencer
- End User
- Unknown

Daniel should expect five people at this step, not the dozens on his list. Unknown is one of the permitted labels, so a contact does not have to be forced into a named role.